Delivering fast, accurate and actionable insights to users proved difficult for a meeting platform that had begun with a simpler offering: it automatically recorded, transcribed and summarized video meetings. The company had appeared after the remote work boom of 2020, when the need to manage virtual meetings efficiently was growing. Those difficulties, as a Claude customer case study recounts, were what led the company, tl;dv, to adopt Claude.